**A response cut short while plenty of loop tokens remain**

An agent on Claude Opus 5.6 has most of its task budget left, yet one response ends abruptly. The task budget, a beta allowance for the entire agentic loop, is only advisory and does not truncate anything. What truncates is the hard per-request cap on generated tokens, and the response reports it through `stop_reason: "max_tokens"`. That cap is the `max_tokens` parameter of the Messages API. For loops running at `xhigh` or `max` effort, 64k is the recommended minimum, leaving space for both thinking and action in every request.